# Worked example: calling Claude on Vertex AI with an impersonated service account

**Task.** A JavaScript program has to send a message to `claude-sonnet-5-6` through Google Vertex AI while impersonating the service account `impersonated-account@projectID.iam.gserviceaccount.com`. It uses `@anthropic-ai/vertex-sdk`, the Anthropic SDK for Google Vertex.

**Picking the method.** The SDK offers three routes to authentication: the default Google Cloud flow, a custom `GoogleAuth` configuration given as `googleAuth`, and a pre-configured `AuthClient` given as `authClient`. Impersonation is an advanced use case, and the third route is the one meant for it.

**Building the credential.** Two classes come from `google-auth-library`. `GoogleAuth` produces the starting client through `getClient()`, which is awaited, and `Impersonated` receives that client as `sourceClient`. The service account to impersonate goes in `targetPrincipal`.

```js
import { AnthropicVertex } from '@anthropic-ai/vertex-sdk';
import { GoogleAuth, Impersonated } from 'google-auth-library';

const authClient = new Impersonated({
  sourceClient: await new GoogleAuth().getClient(),
  targetPrincipal: 'impersonated-account@projectID.iam.gserviceaccount.com',
  lifetime: 30,
  delegates: [],
  targetScopes: ['https://www.googleapis.com/auth/cloud-platform'],
});
```

**Creating the client.** The `AnthropicVertex` constructor takes the finished credential next to the region and the project ID.

```js
const client = new AnthropicVertex({
  authClient,
  region: 'global',
  projectId: 'my-project-id',
});
```

**Sending the message.** The call to `client.messages.create` has three fields here: the `messages` array with one user turn, the `model` name, and `max_tokens` set to 300. The last line prints the result as indented JSON.

```js
const result = await client.messages.create({
  messages: [{ role: 'user', content: 'Hey Claude!' }],
  model: 'claude-sonnet-5-6',
  max_tokens: 300,
});
console.log(JSON.stringify(result, null, 2));
```